**Can a later upload replace an earlier transcript?**

The team behind a Claude-based driving-school scheduler indexes transcript files by object name. One developer proposes hashing every file nightly in case a new upload lands on an old name or under a different encryption key.

In a customer-held Amazon S3 bucket for Enterprise Frontier Safeguards (EFS) on Claude Platform, the transcripts role's policy already constrains its writes. The statement `TranscriptsWritesNamingTheKey` allows `s3:PutObject` on `transcripts/*` only under these conditions:

```yaml
Condition:
  StringEquals:
    aws:SourceIdentity: anthropic-efs-transcripts
    s3:x-amz-server-side-encryption: aws:kms
    s3:x-amz-server-side-encryption-aws-kms-key-id: {"Fn::GetAtt": [RetentionKey, Arn]}
  "Null":
    s3:if-none-match: "false"
```

The write has to ask for SSE-KMS and give the full ARN of the stack's key, so each transcript is encrypted under that key. It also has to carry `If-None-Match`, which makes S3 refuse a write onto a name already taken.